**Adding, listing and removing files from TypeScript**

Adding a file is a POST to /v1/files that answers with `FileMetadata`, and Anthropic's TypeScript SDK names this method `upload`, not `create`. Listing files is a GET to /v1/files, typed `FileMetadataPageCursor`, through `list`. Removing a file by its ID is a DELETE request that yields a `DeletedFile`, through `delete`. All three belong to `client.files`.

```ts
client.files.upload({ ...params })         // POST /v1/files
client.files.list({ ...params })           // GET /v1/files
client.files.delete(fileID, { ...params }) // DELETE /v1/files/{file_id}
```